Two questions can be explored by taking components away from the executive-support agent in anthropics/agent-sdk-workshop. How far does recall of the exec's stated preferences decline from one run to the next? Do drafts come out messier when the agent has no helper to hand writing to? The Chief of Staff Agent breakout suggests dropping the `memory` tool from `config.py` to examine the first, and dropping all sub-agents, so that delegation to `writer` is impossible, to examine the second.